**Two ways to speed up my Claude Opus 5.5 agent, and I can ship only one. How do I pick?**

*The candidates: `low` effort, or staying at `medium` and adding the time-matters sentence with an `[elapsed 252s]`-style clock.*

Decide by how much score you can give up. In Anthropic's single-agent tests on the Claude API, `low` effort saved more time and cost but lost more score.

The sentence and clock at `medium` scored higher than `low` on all three sets: by 9.2 points on DRACO (deep-research tasks), 2.5 on HLE (Humanity's Last Exam, exact-answer questions), and 11.0 on an internal set of research-level physics problems. In exchange, the typical task took 1.2 to 3.2 times as long as at `low`. Choose `low` when speed and cost dominate, and the clock when quality matters more.